"Fluency ceiling" is the default below-level profile for grades 3–5 in the English language arts reference of Anthropic's `k12-lesson-differentiation` skill, used when no formative data is available. The reference defines it as adequate decoding accuracy with low automaticity. For this profile Claude is told to prioritize fluency-supporting structures, namely read-aloud permission and partner/echo reading, alongside comprehension scaffolds. Vocabulary pre-teaching is named as the second lever.